**Could you show me what a complete vault credential looks like in Terraform? I learn faster from a full block.**

Here is the example that the Anthropic Terraform provider's documentation gives for `anthropic_beta_vault_credential`:

```terraform
resource "anthropic_beta_vault_credential" "example_beta_vault_credential" {
  vault_id = anthropic_beta_vault.example_beta_vault.id
  auth = {
    static_bearer = {
      token_wo         = "bearer_exampletoken"
      token_wo_version = 1
      mcp_server_url   = "https://example-server.modelcontextprotocol.io/sse"
    }
  }
  display_name = "Example credential"
  metadata     = { environment = "production" }
}
```

`vault_id` comes from the `id` of an `anthropic_beta_vault` resource. The `auth` attribute uses the `static_bearer` form with the write-only `token_wo`, its companion `token_wo_version`, and `mcp_server_url`. A `display_name` and a `metadata` map complete the block. The token and the URL are placeholders, so replace them with your own values. Setting `token_wo` needs Terraform 1.11 or later.